**Does changing top-level effort between requests break prompt caching the same way on every Claude model?**

No, the models fall into two groups. With Claude Opus 5, Claude Sonnet 5, Claude Fable 5, Claude Mythos 5 and earlier models, a different top-level effort value can cause a miss everywhere: tools, system prompt and messages. With other models, cached tools and the system prompt stay valid, and only the messages can miss.

The reason effort matters at all is that the Claude API treats the effort level as part of the prompt. Messages are at risk in both groups, so for planning purposes, treat any top-level effort change as though it invalidates the whole cache.